When software behaves differently from what was expected and no cause is obvious, Anthropic's Engineering plugin has a skill intended for that moment. The same skill is meant to start when someone supplies a stack trace or error message, or says something like "something broke after the deploy" or "this works in staging but not prod". That skill is `debug`, found in the knowledge-work-plugins GitHub repository, and it runs a structured debugging session.